`"$@"`, with the quotes, is how a wrapper script or `command` hook on a Claude Code self-hosted runner should pass on the arguments it receives. Variables from the runner need quoting as well:

```bash
"${CLAUDE_CODE_REMOTE_SLACK_THREAD_URL:-}"
```

The rule covers every argument and variable, since some values contain characters a shell acts on. They can hold JSON, whole sentences, or a permission rule such as `Bash(npm run test *)`, and the Slack thread link can contain `?` and `&`. Self-hosted environments are a public beta on Team and Enterprise plans.